**Where real premiums would plug into the sample chatbot**

An HTTP endpoint or a database can provide actual quotes for a Claude insurance assistant that uses client-side tools, meaning tools executed by the application. Anthropic's Python example contacts neither. It waits one second and reports a constant 100 USD per month, whatever car or driver Claude passes in, so the figure is not a real price. The comments mark the spot to change:

```python
def get_quote(make, model, year, mileage, driver_age):
    """Returns the premium per month in USD"""
    # You can call an HTTP endpoint or a database to get the quote.
    # This example simulates a delay of 1 second and returns a fixed quote of 100.
    time.sleep(1)
    return 100
```

That stub is the `get_quote` function in `config.py`.